Brinson attribution, Fama-French factor models (abbreviated FF5), PCA, HMM and ESG all appear in the function coverage of a single finance plugin in the Claude marketplace. They sit alongside its optimisation and Sharpe/Sortino functions within a total of 50, run on the live pyvar.com API. That plugin is titled Pyvar Portfolio Analytics.